Hana, a software engineer for a furniture delivery company, prefers to write things as code wherever she can. Her company sends its delivery updates with Novu, and she has two jobs this month: express the notification sequences in code, and hook an agent up to one of the channels.

Both jobs appear in the description of the Novu plugin, a set of skills in the Claude marketplace for building multi-channel notifications with Novu. For the first, the plugin includes skills to "define workflows in code with @novu/framework". The package name she needs to know is therefore `@novu/framework`. For the second, it includes skills to "connect a Novu managed agent to a channel".

These two sit alongside the plugin's other skills, such as designing workflows and triggering notifications. Hana can find the Novu plugin listed at claude.com/marketplace/plugins/novu.